# Worked Example: A Webhook Client Restarts Under MCP Events

An agent uses the MCP Events extension proposal (SEP-3415, created 2026-10-05, status Final; the current specification governs later changes) over Streamable HTTP. It subscribes to `incident.created` in webhook mode, where the server POSTs events to a callback URL. Then its process crashes.

**While it is down.** The subscription lives under a TTL that the client refreshes. Once refreshes stop, TTL expiry removes the orphan. Had the server granted a no-expiry subscription, cleanup would be that server's responsibility, by failure-based collection.

**On restart.** The agent cannot ask the server what it had subscribed to, because no method lists subscriptions. The client owns that state in webhook, poll and push modes alike. It reads its own registry and repeats the idempotent `events/subscribe`. A poll or push client would resume from its stored cursors.

**Headers.** The event's `inputSchema` annotates `region` with `"x-mcp-header": "Region"`, and `params.arguments` has a region value. The client therefore MUST send `Mcp-Param-Region` on this call, on each refresh and on `events/unsubscribe`. The deliveries it receives lack `Mcp-Param-*` headers, since they are not MCP requests.

**First failure.** A configuration slip left `delivery.url` without `https`. The server answers `InvalidParams` (`-32602`), the code it would also use for a malformed URL, a `delivery.secret` that is not a valid `whsec_` value, or arguments that violate `inputSchema`. A well-formed request for a delivery mode that the event type lacks would get `Unsupported` (`-32026`).

**Second failure.** The URL is fixed, but the receiver is not yet running. The server returns `CallbackEndpointError` (`-32027`), a webhook-only code for endpoints that fail verification or cannot be reached, with `data.reason` set to `connection_refused`. The other `lastError` categories are `timeout`, `tls_error`, `http_4xx`, `http_5xx` and `challenge_failed`. The agent starts the receiver and subscribes again.